Chats in a furniture design assistant get long, and the developer sets the `compaction` parameter on a Claude Messages API request to shrink one. Earlier, a material-stress test had replied "still running" and finished later. The request returns the 400 error `` `compaction` cannot be used with a running or late `tool_result` ``.

The `compaction` parameter belongs to compaction on demand, which can't be combined with async tool results in `messages`. That covers running results (`status: "running"`) and late results, which follow an earlier result of the same call. The restriction holds even after every call has ended.

Leave the parameter out. This conversation has never received a `compaction` block from compaction on demand, so another route is open: compaction at a token threshold, a `context_management` edit that works with async tools. If `messages` did contain such a block, the API would reject that route too.